A dog-grooming salon's booking assistant runs on the tool runner, the beta Claude SDK helper that drives the tool-calling loop. The developer adds two functions, one that cancels appointments and one that charges no-show fees, and assumes that Claude's request for either will arrive as a suggestion the app can review.

That assumption is wrong. The runner executes a tool function automatically whenever Claude requests it, so the fee is charged as soon as Claude asks. Tools with side effects, such as sending emails, modifying databases or making financial transactions, need two protections: validate the inputs Claude supplies, and hold destructive operations for human approval.

For the salon, the fee function should check the amount and booking before acting, and cancellations should wait for staff. A manual agentic loop is the recommended place for approval, with the check made inline before the function is called.